**The `sandboxes/` directory in `anthropics/anthropic-cli`**

`sandboxes/` is a directory in the `anthropics/anthropic-cli` repository, the repository of `ant`, the official Claude Platform CLI. It holds the pieces for running Claude Managed Agents self-hosted sandboxes. Although it sits in the same repository as the CLI, `sandboxes/` is a separate Go module, and it comes with a README of its own.